**Q: Which env var does my Admin API key go in for Claude rate limit calls? I assumed admin keys had their own variable.**

Put it in `ANTHROPIC_API_KEY`. For calls to the Rate Limits API, which is part of the Claude Admin API, both the Anthropic SDK's default client and the CLI read the Admin API key from that environment variable.

With the variable set, the Python SDK client needs no arguments:

```python
client = anthropic.Anthropic()

rate_limits = client.organization.rate_limits.list()
```

Check what the variable holds in the process that makes the call. If it contains a key scoped to a single workspace, such as a workspace key, the Rate Limits API won't accept it.